**Q: My Zoom MCP call from Claude Code came back with `Invalid access token` (`-32001`). That can only mean the token expired, right?**

No, expiry is just one of three causes. According to the troubleshooting guide in the Zoom plugin for Claude, the Zoom MCP server returns `Invalid access token` when the access token has expired, when it has been revoked, or when it lacks the exact MCP scopes (permissions attached to the token) that the tool you called needs. An unexpired token can therefore still trigger it.

The recommended fix has four parts: refresh the token, update the `ZOOM_MCP_ACCESS_TOKEN` environment variable, restart Claude Code, and verify the MCP-specific granular scopes. For example, the `search_meetings` tool requires `meeting:read:search`.